Aisha, a site reliability engineer, writes a check showing when her company's Git-backed Claude Plugins were last pulled and from which commit. It crashes on some entries while parsing a date.

The data comes from List Plugin Marketplaces (`GET /v1/organizations/plugin_marketplaces`) in the Claude Plugins API. `created_at` and `last_sync_ended_at` are RFC 3339 timestamps, and `last_sync_read_sha` is a commit SHA:

```json
"last_sync_ended_at": "2026-03-14T09:26:53.589793Z",
"last_sync_read_sha": "9fceb02d0ae598e95dc970b74767f19372d61af8"
```

Both of these fields are null for a marketplace not synchronized from a repository, so her check must handle null. The SHA is also null until an attempt first reads the repository, and it doesn't prove that the content was accepted; `sync_status` gives the outcome. The API serves Claude Enterprise organizations only, excluding Claude Platform (Claude Console) and HIPAA-readiness organizations.